A body background of #0d1117 with #c9d1d9 text, and file cards in #161b22 bordered by #30363d, make up the dark look of a diff review playground. The light counterpart has a #f6f8fa body with #1f2328 text and #ffffff file cards bordered by #d0d7de. Playgrounds are expected to support both modes, according to the diff review template that ships with the playground skill in the anthropics/claude-plugins-official repository.